To begin a fresh conversation with Claude at once from an Android home screen, look for the spark icon and tap it. That icon identifies the main chat button of the Claude Android widget, a home screen feature for devices on Android 8.0 Oreo or newer. A conversation opened this way is counted against the person's usage limit, like anything else launched from the widget.